**MCP tunnel traffic goes over Cloudflare, so Cloudflare can read our tool calls, right?**

No. For MCP tunnels on Claude Platform (research preview), which reach your private Model Context Protocol (MCP) servers, Cloudflare supplies the outbound transport but cannot read MCP request or response payloads. It does receive four kinds of connection metadata:

- the egress IP address of the host running cloudflared, Cloudflare's open-source tunnel connector
- a cloudflared host fingerprint
- connection timing and byte-volume
- the `*.tunnel.anthropic.com` subdomain assigned to your tunnel

Cloudflare acts as a subprocessor for the research preview, and Anthropic's agreement with Cloudflare restricts how Cloudflare may use this telemetry.